**Server-side image normalization in build-mcp-app**

The build-mcp-app skill from Anthropic's mcp-server-dev plugin advises normalizing image shapes on the server when the data behind an MCP app comes with images of wildly varying aspect ratios. The server rewrites each image to a predictable variant, square-bounded for example, and does so before fetching it for inlining as a data URL. On the widget side, the image container then gets a fixed `aspect-ratio` together with `object-fit: contain`, so every image sits centered.